Last month Greta posted a link to her Claude conversation about sourdough troubleshooting in a baking forum. She has since decided that she doesn't want strangers reading it, but she can't edit the old forum post to remove the link.

She doesn't need the forum's help, because Claude lets her unshare the chat from her side. Unsharing takes three steps:

1. Click "Share" in the upper right corner of the chat. If that button isn't visible, click the three-dot menu "···" next to the chat's title and select "Share session" or "Share chat."
2. Click the visibility dropdown.
3. Change the chat from "Public" to "Private."

Switching to "Private" disables the direct link, so the address sitting in the forum post stops giving access to the snapshot of her conversation.